Each time he wants to check that US-routed Claude access works, the developer of a home-brewing journal app writes a throwaway script. A single terminal command would do.

The `ant` CLI can send a message to Claude on Amazon Bedrock's `bedrock-runtime` endpoint. An environment variable, `ANTHROPIC_BEDROCK_REGION`, picks the AWS region. The `us.` prefix on the model ID selects the US regional (CRIS) endpoint, which routes traffic through that geography. For Claude Opus 5.6:

```bash
ANTHROPIC_BEDROCK_REGION=us-west-2 ant messages create \
  --model us.anthropic.claude-opus-5-6 \
  --max-tokens 1024 \
  --message '{role: user, content: "Hello, world"}'
```

The region has to be one the prefix covers, as `us-west-2` is for `us.`. Swapping in an older model takes care: those numbered 4.6 or lower don't support API version `2026-10-21` on Bedrock and need an earlier one.